Asked to rearrange a week of heating schedules, a smart-home assistant goes quiet partway through. The app marks the request finished, yet the thermostat never changes.

The app treated the `idle` status of a Claude Managed Agents session (beta, header `managed-agents-2026-04-01`) as proof of completion. The status means that the agent is waiting for input, and that input may be a user message or a tool confirmation. An agent that pauses for confirmation of a tool call is `idle` with the job half done.

Two more cases produce the same status. A session created without `initial_events` starts in `idle`, before any work has been sent. A session can also be `idle` while a workflow run is still open, whether running or paused. Before showing "finished," the app should check for a pending confirmation and for open runs.